The **Automatically import earlier third-party sessions** switch in the Enterprise Admin Console should be set before Claude Desktop users sign in to the organization. If an admin turns it on later, each device migrates users' earlier work the next time the app starts. Any scheduled task that a user made again in the meantime then appears twice: the earlier copy can arrive turned off, or both copies can run, so users should check their scheduled tasks. Turning the switch off later leaves the items on devices that already migrated.